After a university careers fair, a campus recruiter named Adaeze has a stack of résumés. She wants each graduate entered in Manatal with degrees and internships attached, then put forward for a junior analyst opening, and she asks which operations Claude would actually have available.

The Manatal plugin for Claude publishes its tools, the named operations it provides, on its Claude marketplace listing. For candidates these include `create_candidate` and `get_candidate`, along with `add_candidate_education` and `add_candidate_experience` for a person's background. The tool `add_candidate_to_job` covers putting someone forward for a job. For reading details back, the list has `list_candidate_educations`, `list_candidate_experiences` and `list_candidate_tags`. Adaeze's workflow of creating a graduate, recording study and work history, and attaching the person to the opening lines up with those names.